A freelance web developer has agreed to move a small bakery's ordering site onto Cloudflare. She has never deployed anything there, and she wants help that runs from writing the app through checking it to putting it live.

The Cloudflare plugin, listed in the Claude plugin marketplace on claude.com, is meant for that span of work. Its listing reads: "Build, test, and deploy applications on Cloudflare with platform guidance Skills and the Cloudflare MCP server." The three verbs match her three stages. The plugin relies on two things: Skills that give guidance on the Cloudflare platform, and the Cloudflare MCP server.

She can find the listing at https://claude.com/marketplace/plugins/cloudflare, where there is an install option and a link for viewing the plugin's source.